# Code review: switching a Claude Tag Bundle Domain between allow and block

A pull request adds request bodies for the Claude API's beta Update Bundle Domain endpoint (`POST /v1/organizations/claude_tag/bundles/{bundle_id}/domains/{domain_id}`). That endpoint edits a Bundle Domain, which is a network rule of a Claude Tag Bundle. The first body turns an allow rule into a block rule:

```json
{
  "action": { "type": "block" },
  "match": { "hosts": ["*"] }
}
```

**Comment 1: three fields are missing.** Omitted fields normally stay unchanged on this endpoint, even within `match`. Changing `action` is the exception: `ports`, `methods`, and `path_patterns` have to come along in the same request.

**Comment 2: `*` is not permitted here.** The list `["*"]` exists to allow every host. It cannot be used in a block rule, and it cannot sit beside other hosts. Name the hosts instead.

Suggested version:

```json
{
  "action": { "type": "block" },
  "match": {
    "hosts": ["example.com"],
    "methods": null,
    "path_patterns": null,
    "ports": null
  }
}
```

With `{"type": "block"}` the matched requests are refused, and the nulls extend the rule to every method, path and port.

The second body in the pull request reverses the change by copying those same nulls and setting `action` to `{"type": "allow"}`, which lets requests through.

**Comment 3: `ports` needs real values.** A null `ports` means every port, but it cannot be null for an allow rule. List the port numbers:

```json
{
  "action": { "type": "allow" },
  "match": {
    "methods": ["GET", "HEAD"],
    "path_patterns": null,
    "ports": [443]
  }
}
```